A retailer looking for an order in which to adopt AI can begin by aligning stakeholders and establishing governance, which together form the foundation. Strategic pilots come second, and they are designed to deliver quick, impactful wins. In the third step, the retailer scales whatever has worked and builds organizational capability at the same time. This sequence is the structured approach that Anthropic describes in "The enterprise AI transformation guide for retail."